For companies that lack engineering depth, custom-built AI tools are slow, expensive and fragile. That judgment is why Claude, while scanning portfolio companies for AI quick wins, is told to prefer products a company can simply purchase and put into use. The preference is labeled "Off-the-shelf first," and it appears among the important notes of Portfolio AI Readiness, the ai-readiness skill in the private-equity plugin that Anthropic publishes in its financial-services repository on GitHub.